**What the Developer and Admin Console roles grant on Claude Platform on AWS**

**Developer** is the narrower of the two Claude Console roles on Claude Platform on AWS, granting read access to usage, cost, and rate limit information. **Admin** is the broader one and opens every Console page and setting that Claude Platform on AWS makes available. The role is not the whole picture: on pages such as **Workspaces**, **Agents**, and **Credential vaults**, the IAM policies of the signed-in principal determine what either role can view and manage.